**I figured Claude Opus 5.6 and Opus 5.5 would catch the same things in a loan review. Is there anything suggesting otherwise?**

One customer's test suggests a difference. An unnamed customer quoted on Anthropic's AI agents solutions page gave a credit committee review as an example of a long, multi-step task for Claude Opus 5.6. In one of their evaluation tasks, working from a one-line prompt, Opus 5.6 read a loan's full amendment chain, including an amendment filed only as an exhibit. The customer said it caught where the company's filings disagreed with the credit agreement, "details Opus 5.5 missed." The comparison comes from one eval task run by that customer.